A new customer success associate, Tomás, has inherited an account with a hotel group. Questions about it come up several times a week, and he has been saving them in a notes file until a senior colleague is free.

He can put them to Claude Tag instead, which is Claude added to a channel as @Claude. The account's channel has the company's customer relationship management (CRM) system connected, so that channel is the place to ask. Tomás should ask each time he has a question about the account or one of its deals, and he should name the information he wants, such as recent activity, open items or where the deal stands. A suitable message is: "@Claude show me recent activity and open items for the hotel group."